A cloud architect plans to move her company's model traffic to another region and add a second provider as a backup. The last time she did something similar, she emailed two hundred developers new configuration values and spent a week chasing those who missed the message.

With Claude apps gateway, a self-hosted service between Claude Code and model providers, the change stays on her side. Clients speak one protocol to the gateway, the Anthropic Messages API. The gateway translates each request for its upstream, the provider that performs the inference, and fails over between upstreams.

She can therefore change regions, providers, or failover order without developers noticing or reconfiguring anything. For this migration she edits the `upstreams` block in `gateway.yaml`, for example to place Microsoft Foundry behind Amazon Bedrock, and developers keep using the same gateway.